**A designer with no admin rights brings in a teammate**

Leo is a product designer and an ordinary member of his company's Claude organization. His new desk neighbour needs access, and his habit so far has been to message the busy admin and wait.

Member-to-member invites let any member of a Claude Team or Enterprise organization invite a teammate by email, even without being an admin, as long as the feature is enabled. Leo opens the account selector in Claude, goes to the invite flow, enters his colleague's email address and submits it.

The address must match one of the organization's allowed domains, the same restriction that applies to other join methods. Depending on the organization's approval setting, an admin may need to approve the invite before it's sent. The colleague is assigned the default member role and placed in the lowest available seat tier.